**Waiting on a scan before the plugin is pinned**

Members can lose a plugin after an upload for as long as it is unpinned, and that can be the state while a Plugins API release pipeline is still being set up. Someone waiting on a `processing` content scan during setup has two options. One is switching to another version, though re-uploading identical files is ruled out as the way to switch. The other is rechecking, which means running the pipeline step **Check the scan of the version you want served** again.